**Q: We'd like feedback from staff on Claude's answers. Can Claude Desktop collect ratings, and where do they end up?**

Turn on `rateChatsEnabled` ("Rate chats"), a boolean key in Claude Desktop on 3P (third-party deployments) available since version 20.10192.0. It lets users rate Claude's responses in the Claude tab and sends that feedback to your OpenTelemetry collector. Each rating arrives as the event `custom3p_reply_rated` and names the user as other events do.

What the user typed in a rating is always sent, whatever `otlpContentCapture` (the list of content categories sent unredacted) says. Also check `otlpDesktopLogLevel`, the export level for the app's own events, because users cannot rate responses when it is `off`.